Flyers uploaded to a neighborhood events calendar often omit the ticket price or the venue. The developer's first idea is to leave those two fields out of the schema's `required` list so that Claude can skip them.

For structured outputs, which make Claude's response match a JSON Schema, a better practice on any model is to require every property and permit `null` wherever the input might have no value. This helps avoid losing values. A type list expresses it:

```json
{
  "type": "object",
  "properties": {
    "title": { "type": "string" },
    "venue": { "type": ["string", "null"] },
    "price": { "type": ["number", "null"] }
  },
  "required": ["title", "venue", "price"],
  "additionalProperties": false
}
```

One caution applies to Claude 5.5 and earlier models: there, each property that allows `null` counts toward the limit on union types.